**`output_config.effort` when left unset**

`output_config.effort` governs how deeply a Claude model thinks, and its default depends on the model. Claude Opus 5.5, Claude Opus 5.6 and Claude Sonnet 5.6 use `medium` if the Messages API request says nothing, while Claude Opus 5 uses `high`. Thinking is always on for the first three, so effort is the way to change depth there. State it explicitly in the body:

```json
"output_config": {"effort": "high"}
```